At a planning meeting, a security manager for a mobile game studio is asked why the team should join its separate scanning, review, and fixing steps into a single process. The current arrangement works, though slowly. Anthropic gives its reason on its cybersecurity solutions page: "As offensive capability accelerates, the find-and-fix loop has to close faster." The find-and-fix loop is the path from discovering a vulnerability to patching it. Anthropic's answer to that pressure is to have Claude run threat modeling, discovery, verification, triage, and patching as one continuous loop on the codebase. Context is carried from each stage to the next, so a finding reaches the fix with its full history. The manager can report that the case for the loop, as Anthropic makes it, rests on speed relative to attackers.